**Questions from new MCP extension authors**

The answers below come from SEP-2133, the Model Context Protocol (MCP) proposal for optional extensions, created 2025-01-21. It is Final and kept as a historical record, so the current specification is authoritative for anything changed since.

*Which version format must my extension use?*
None is mandated. Versioning is a SHOULD, and the exact approach is left unspecified.

*Can I declare that my extension depends on a core protocol version or on another extension?*
SEP-2133 does not say whether or how. It also defines no way to advertise schema modifications and no profiles, which would be groupings of extensions. These topics, among others, were deferred so that a first structure could get going, and they may be added later.

*May I keep building a competing product?*
Yes. Developers acknowledge that they may compete with other participants, may create rival extensions and protocols, may license their technology to third parties for competing solutions, and need not implement any extension. Official status is not exclusive, and repository maintainers serve as individuals using their best technical judgment.

*What do I promise by contributing to an official extension repository?*
You represent that you have legal authority to grant the rights and that the contribution is original or that you have sufficient rights to submit it.

*Can I revoke the license later?*
No. The grant to the Linux Foundation and recipients of the specification is irrevocable, perpetual, worldwide, non-exclusive, no-charge and royalty-free. It covers reproducing, preparing derivative works of, publicly displaying, publicly performing, sublicensing and distributing the contribution, plus making, having made, using, offering to sell, selling, importing and otherwise transferring implementations. No further patent, trademark, copyright or other intellectual property right is granted by implication, waiver, estoppel or otherwise.